# System design interview: compacting a live Claude API conversation

**Question.** "You are building a tabletop-game companion on the Claude API. Players talk to it for hours and notice every delay. How do you keep the history manageable?"

**A strong answer begins with the default.** Compaction swaps older turns for a summary. Of the two beta kinds, compaction on demand is the one to begin with and to use wherever it is available, since it handles more common use cases than compaction at a token threshold.

**It then tests the default against the requirements.** Three needs favor the on-demand kind:

- The application has to control the moment of compaction.
- The application cannot stop while a summary is being written.
- Recent turns must be kept together with their thinking.

The game companion has the first two. Scene breaks are natural moments to compact, and players should not be left waiting.

**Follow-up: "How do you avoid the wait?"** The basic on-demand loop summarizes the entire conversation while the application stands idle. Background compaction removes the wait: play goes on while the summary request runs, and the application swaps the resulting block in upon arrival. This can be combined with keeping recent turns word for word.

**Follow-up: "Why not the threshold kind? It is less code."** That is true: a single parameter on ordinary requests sets a trigger, the API compacts when input tokens hit it, and the application appends the response as usual while the API drops what came before the block. The compaction happens inside the request that reaches the threshold, however, so it cannot be moved to the background.

**Follow-up: "When would you pick it?"** It is the right choice when you want the API to manage context within ordinary requests.